Requests from the latest version of the Claude Platform `ant` CLI fail when `--profile` names a profile that doesn't exist. A profile is the named entry that holds a stored sign-in, created for example by `ant auth login --profile work`. A developer who has forgotten a profile's exact name can see the profiles by running the listing subcommand, `ant profile list`:

```bash
ant profile list
```